**What's the most reliable signal that a Claude Managed Agents session stopped because of its spend cap?**

Use the session-level `stop_reason`. In Claude Managed Agents (beta), a session that pauses at its budget emits `session.status_idle` with `stop_reason` set to `budget_reached`. Thread-level events are less dependable for this purpose. Threads that pause at the cap report `budget_reached` on `session.thread_status_idle`, but a thread whose final request both crosses the cap and completes its turn reports `end_turn` there instead. The session still reports `budget_reached` in that case. Code that only inspects thread events could conclude that the agent finished normally, send a `user.message`, and get a 400 error, because a session at its budget rejects events that would start new work.